**Q: I assumed the backend that serves Claude is interchangeable in self-hosted Claude Managed Agents, and that anything unsupported would just throw. True?**

No on both counts. The `inference.provider` value names the provider that answers your server's model calls, and some features depend on it. The values are `anthropic` (the Claude API), `bedrock`, `vertex`, `foundry`, and `gateway`. That last one means your own model gateway, and it comes with an additional `format` setting.

A missing feature doesn't always cause an error, so you can't rely on failures to reveal a gap. Check feature support before you pick a provider and again before you switch. Support can also differ by model and by region, which makes your provider's own documentation worth checking as well.